**Java dependencies for Claude on Bedrock: is one artifact enough?**

*I added `anthropic-java` to my build. Is that all I need for Amazon Bedrock's `bedrock-runtime` endpoint? We have both Gradle and Maven projects.*

You need two artifacts from the Anthropic Java SDK, `com.anthropic:anthropic-java` and `com.anthropic:anthropic-java-bedrock`, both on version 2.x. That is the last major version before API version `2026-10-21`, which Claude models numbered 4.6 or lower don't support on Bedrock. Gradle expresses the range as `2.+`:

```groovy
implementation("com.anthropic:anthropic-java:2.+")
implementation("com.anthropic:anthropic-java-bedrock:2.+")
```

Maven writes it as `[2.0.0,3.0.0)`:

```xml
<dependency>
    <groupId>com.anthropic</groupId>
    <artifactId>anthropic-java</artifactId>
    <version>[2.0.0,3.0.0)</version>
</dependency>
<dependency>
    <groupId>com.anthropic</groupId>
    <artifactId>anthropic-java-bedrock</artifactId>
    <version>[2.0.0,3.0.0)</version>
</dependency>
```